**Tool runner: division of labor between developer and SDK**

The tool runner is the part of the Claude SDKs, under the beta messages client, that executes the agentic loop. That loop is the cycle in which a program calls the Claude API, checks `stop_reason`, runs the tools Claude asked for, appends the results, and starts over. With the runner, the developer keeps three jobs: write each tool as a function, hand the list of functions to the runner, and collect the final message after the loop completes. The repeated calling, checking, running and appending belong to the SDK.